**Q: I'm new to all this and just heard about Claude Tag. If we add it to our Slack, how does Claude end up in our conversations, and how does it get at the things it needs to do real work?**

Your team decides both of those things. Claude Tag, which Anthropic released in beta for Team and Enterprise customers on June 23, 2026, is built to bring Claude into Slack as a teammate. You give Claude access to the Slack channels that you choose, and you connect it to your tools, your data and your codebases. The channel access puts Claude where your team talks, while those connections link it to the systems and code your team works with.